**Q: I always assumed effort had nothing to do with the prompt, so switching the top-level effort setting mid-conversation can't affect caching on the Claude API. Right?**

That assumption is wrong. Anthropic tested this in October 2026 on the Messages API with a cached 101,000-token conversation, no tools, adaptive thinking, the 5-minute cache, a system prompt breakpoint, and automatic caching. Top-level effort moved from each model's default to `low` on Claude Fable 5.1 and Claude Sonnet 5.5, and to `high` on Claude Opus 5.5 and Claude Haiku 5.5. On all four models the request read only the 20,000-token system prompt and wrote the other 81,000 tokens again. The cached messages were lost and the cached system prompt survived. A per-message effort change in the same test rewrote nothing.